**Isn't Lawtern's question-answering skill for Claude limited to business and commercial matters?**

No. The pytanie-prawne skill in the Lawtern plugin for Claude, whose name means "legal question" in Polish, answers legal questions under Polish or EU law across a wide set of fields. Those listed include civil, labor, real estate, inheritance and family law, as well as criminal law and petty offenses. Consumer, tax, administrative and data protection law are also named. A question about an inheritance or a family matter falls within its scope just as a tax question does. Keep in mind the condition on Lawtern's marketplace listing: the answers are informational and do not constitute legal advice.